Both the facilities group and the events group at a university chose `room-finder` as the name of their Claude add-on. The events developer uploads second and is refused, with an ID in the error that looks tempting to reuse.

This is `409` `plugin_name_taken` from `POST /v1/organizations/plugins` in the Plugins API for Claude Enterprise. Plugin names are unique within a marketplace, and this one is in use there. The handling has an order:

1. If an earlier attempt of yours might have created the plugin, first find out whether that upload was stored.
2. Upload a version to `details.plugin_id` only when it is the plugin you meant to update, since someone else might have made it.
3. Otherwise, or when `details.plugin_id` is absent, change `name` in the manifest and upload under the new name.

Here the ID belongs to the facilities group, so the events developer renames the add-on.